A script can slip past read limits in a Claude Desktop Code session that has no running sandbox. When the session's permission rules or mode permit a command like the one below, whatever the program opens outside the session's folder and allowed roots goes unprompted, because Claude Code can't observe a running program's reads.

```bash
python3 report.py
```

Approval is required only for commands that Claude Code identifies as reading outside the working directories, or whose command line it can't analyze. That is how `blockReadsOutsideWorkingDirectories` treats unsandboxed shell commands, in Claude Desktop 1.46388.1+ with Claude Code v2.1.257+.